Before matching end customers who have no eligibility mark yet, a Claude Platform company can find out whether its copy of Anthropic's list is current. Send again the first request used when downloading the list through the API, and check whether the ID differs from the stored one. If so, fetch the new file and apply it to the unmarked end customers. IDs change because each addition or removal of companies creates a new version of the zero data retention (ZDR) eligibility list.